**`\` + `Enter`, `Ctrl+J` and `Option+Enter` in Claude Code**

`\` followed by `Enter` is Claude Code's quick escape for multiline input, and it works in all terminals. `Ctrl+J`, the control-sequence method, also enters multiline input and works in any terminal without configuration. `Option+Enter` is a third method, available on macOS after enabling Option as Meta in the terminal. Code blocks and logs need none of these keys, since they can be pasted directly into the prompt.